The nightly pipeline at an insurance-quote comparison site has no person sitting at it and no browser to click through, yet it has to launch the same autonomous test-writing agent that engineers start from their desks. With Claude Managed Agents (beta), those two places call for different authentication. At a desk, the recommended method is to install the `ant` CLI and sign in:

```bash
ant auth login
```

That command opens a browser, and the Claude SDK then uses the resulting credentials automatically unless `ANTHROPIC_API_KEY` is set. The pipeline is a CI job, and for code that runs in CI or on a server with an identity provider, the method to set up instead is Workload Identity Federation. The team therefore keeps the CLI sign-in for local development and configures Workload Identity Federation for the nightly job.